**Agent versions and skill versions in `anthropic_beta_agent`: a comparison**

The `anthropic_beta_agent` resource of the Anthropic Terraform provider, which is in public beta, defines a Claude Managed Agents agent. An agent can depend on other versioned objects, and two of these references have a `version` attribute with different rules.

The first is a predefined agent, meaning an agent that a workflow run's plan can use. These are listed in `multiagent.multiagent_20261001.workflows.enabled.predefined_agents`, where an entry can hold an `agent` block with an optional `id` and an optional `version`. The second is a skill. Each entry of `skills` is either an `anthropic` block or a `custom` block, and both offer optional `skill_id` and `version` strings.

| | Workflow predefined `agent` | `skills.anthropic` and `skills.custom` |
|---|---|---|
| Identifier | `id` (String), the agent ID | `skill_id` (String) |
| Type of `version` | Number, at least 1 if specified | String |
| When `version` is omitted | Stays at the version that was latest when the agent was added | Defaults to latest |
| When `version` is removed | Current version is kept | Current value is kept |
| What disturbs the kept value | Changing `id` or the entry's position in the list moves an omitted version to the latest | Editing or moving the list entry can reset it |

The two references agree on one point: deleting the `version` line does not by itself change the version in use. They also share a sensitivity to list order, so rearranging entries can change versions in both cases.

For predefined agents, omission is not a way to track new releases. To follow new versions, set `version` to the referenced agent's own `version` attribute.